**Event order at a Managed Agents session budget**

`session.thread_status_idle` is the first event type on the stream when a Claude Managed Agents (beta) session reaches its budget; one arrives as each thread pauses, with a `stop_reason` of `budget_reached`. Next comes `session.usage`, carrying the session's cumulative usage and list cost. `session.status_idle`, also with `budget_reached`, follows it immediately. When workflow runs are open, each run that isn't already idle gets a `workflow_run.status_idle` event as well.